A contractor is building an invoice-sorting service for a client. She can edit and deploy the code, which calls Claude through the Anthropic SDK, but she has no admin rights on the client's Claude Platform account. She still needs to see how long each call takes and how many tokens it uses.

OpenTelemetry SDK tracing suits her position because it requires no permission, whereas API tracing needs Admin permission. The setup happens entirely in code: she installs the SDK and registers a tracer provider. The SDK then produces spans, the individual steps of a request's trace, which she views in the observability platform the project already uses. This gives her Messages API requests, token usage, client tools run by the tool runner, and other SDK requests such as file uploads. It covers only clients that use the Anthropic SDK, which describes her service.